# Briefing: Detecting Changed Memories with the Anthropic Terraform Provider

**Subject.** The `anthropic_beta_bedrock_memories` data source lists memories from a memory store. Several of the fields it returns help establish whether a memory has changed, when, and by whom.

**Fields available.** Each item is read-only and carries `id`, `path`, `type`, `memory_store_id`, `memory_version_id`, `content`, `content_sha256`, `content_size_bytes`, `created_at` and `updated_at`. An item's `type` is `memory` or `memory_prefix`.

**Checking a local copy.** `content_sha256` is a SHA-256 digest of the memory's UTF-8 content bytes, written as 64 lowercase hex characters. It is populated whatever the `view` argument, which controls whether `content` is included, is set to. The server applies no normalization, so a hash computed locally over the same bytes will match and can be used to test for staleness. The same hash can be supplied as a `content_sha256` precondition when updating the memory.

**Identifying the latest version.** The current content of a memory sits in the memory version named by `memory_version_id`, an ID of the form `memver_...`. Versions carry no "latest" flag. The way to recognize the current one is to compare a version's ID with this field.

**Dating and attributing a change.** Both timestamps use RFC 3339: `created_at` for when the memory was created and `updated_at` for when it was last changed. For the identity of whoever made that change, consult `created_by` on the memory version that `memory_version_id` references.